**Q: How do I add a new project to the Anthropic TypeScript SDK ecosystem tests?**

Create `ecosystem-tests/<name>/project.json`. The runner picks up any directory that has such a file. Its fields are:

- `description`, which says what the project covers.
- `steps`, the commands to run in order after install, written as argv arrays.
- `packageManager`, one of `npm`, `pnpm`, `yarn` or `bun`, which decides the install command.
- `requires`, the binaries that must be on `PATH`.

Three more fields are optional. `minNodeVersion` skips the project on older Node versions. `perNodeVersion` runs it once per major listed with `--node-versions`. `knownFailure` states why the project currently fails because of an SDK bug.